**We've just taken on a client who uses Square. Am I right that the first review of their account in the Numbers Game – Square plugin doesn't alter anything?**

That's right. To get a new Square account ready to book, the Numbers Game – Square plugin (NumbersGame MCP Square in the Claude marketplace) gives one read-only look at the account. That look covers four things: the account's locations, its catalog categories with 30 days of sales, its payout destinations, and the ledger accounts still to map. The plugin is meant for accounting firms that book a client's Square point-of-sale activity into QuickBooks Online or Xero, and this review is the preparation step for an account that is new to the firm.